The engineering lead at a regional hotel group is breaking a project into tickets. His team will put Zoom's automated assistant on the booking site, and he needs to know the stages of the work from page load to page exit.

The virtual-agent skill in the Zoom plugin, a partner-built Claude plugin in the anthropics/knowledge-work-plugins repository, describes the web lifecycle of Zoom Virtual Agent in six steps:

1. Inject the script with an API key and env.
2. Wait for `zoomCampaignSdk:ready` or `waitForReady()`.
3. Register event listeners.
4. Execute control calls (`open`, `close`, `show`, `hide`, `endChat`).
5. Optionally refresh user variables with `updateUserContext()`.
6. Remove listeners during page teardown.

Only the fifth step is marked optional. He can write one ticket per step and keep them in this order, so that waiting for readiness comes before listeners and control calls.